# Running a Claude Code hook only for certain commands or files

Priya, a frontend developer, has a Claude Code hook (a user-defined command that runs at set points in Claude Code's lifecycle) that fires on every file edit. The first lines of her script exist only to skip files that aren't TypeScript.

The `if` field on a hook handler does that filtering for her. It takes permission rule syntax and checks tool name and arguments together. What the parenthesized pattern compares against depends on the tool:

- `Bash`, `PowerShell`, `Monitor`: the command, as in `Bash(git *)`
- `Read`, `Edit`, `Write`, `NotebookEdit`: the file path, as in `Edit(*.ts)`
- `Grep`, `Glob`: the call's `pattern` argument

For any other tool, she writes the tool's full name alone and inspects the input inside her script. The field works only on `PreToolUse`, `PostToolUse`, `PostToolUseFailure`, `PermissionRequest`, `PermissionDenied` and `PreSkillShellCommand`.